**Oversized images in a Managed Agents session**

Either dimension can disqualify an image in a Claude Managed Agents session (beta, Claude API): too much width or too much height is enough. The threshold drops when a model request contains many images, so the image count of the request matters as well as the image's size. The agent continues without the oversized image, and the session emits a `session.error` event whose error type is `image_dimensions_too_large_error`.